**Reference: Tools in the LlamaParse Plugin for Claude**

The LlamaParse plugin, listed in the Claude marketplace, gives Claude a connection to the LlamaParse service for reading, searching, and drawing structured data from documents. Its stated purpose is to make documents into agent-ready context for Claude, and it needs a LlamaParse account. The marketplace listing names 22 tools in a single alphabetical list. They are sorted here into three groups according to their names.

**Document processing (seven tools)**
- `parseFile`
- `parseWithLiteParse`
- `extractFile`
- `generateExtractionConfig`
- `classifyFile`
- `splitFile`
- `estimateFileComplexity`

Two of these are parsing tools. The name `parseWithLiteParse` refers to LiteParse, the open-source parser from the same makers.

**Indexes (eight tools)**
- `createIndex`
- `syncIndex`
- `getIndexStatus`
- `listIndexes`
- `findFilesInIndex`
- `grepFileFromIndex`
- `readFileFromIndex`
- `retrieveFromIndex`

This is the largest group. Judging by their names, the first four concern the index itself, while the last four concern finding and reading content held in it.

**Uploads, directories, and projects (seven tools)**
- `getUploadUrl`
- `uploadFileByUrl`
- `createDirectory`
- `addFilesToDirectory`
- `listDirectories`
- `listDirectory`
- `getUserProjects`

Two names in this group are easy to confuse, because `listDirectories` (plural) and `listDirectory` (singular) are separate tools. There are also two tools related to uploads, `getUploadUrl` and `uploadFileByUrl`.

Every tool name is written in camel case and starts with a verb, such as create, get, list, or parse. The marketplace page gives the names only and does not document parameters or return values.